How many fingerprints belong on the list? A wind farm operator's engineer is checking a Claude Enterprise MCP tunnel after a token leak and has to tell the Owner which certificate authorities (CAs) should be there. The turbine-data tunnel has a production install, a second install on the same cluster, a stopped install, and a Docker Compose install that later gained an extra host.

The list begins with the printed CA fingerprint of each install of the tunnel. Stopped installs count, and so do installs that share a cluster or host, so the engineer prints a fingerprint for all four.

The extra host uses its first host's CA, so it brings no CA of its own to this step. Next, with the Owner's help, the engineer adds any other CA that a proxy might still serve.